**I've been writing software for years and I'm tired of stale examples. My understanding is that the Exa connector for Claude looks through GitHub and StackOverflow for code context. Have I got that right?**

You have, according to Exa's page in the Claude marketplace. The description there says Exa MCP finds the best code examples and documentation, and it names three places it searches: billions of GitHub repos, docs sites and StackOverflow. The stated purpose, in the listing's words, is "to give you fresh coding context." So documentation sites belong on your list alongside the two sources you mentioned. The "best" and "billions" wording is the listing's own claim about Exa MCP, the name it uses for the connector.